# Manual, automated and IT-dependent manual controls compared

Anthropic's audit-support skill, the SOX 404 skill in the finance plugin of the knowledge-work-plugins repository, distinguishes control types by who or what performs them.

| Type | The skill's definition | Examples it gives |
|---|---|---|
| Manual | Performed by people using judgment, typically through review and approval | Management review of financial statements and key metrics; supervisory approval of journal entries above a threshold; three-way match verification; account reconciliation preparation and review; physical inventory observation and count; vendor master data change approval; customer credit approval |
| Automated | Enforced by IT systems without human intervention | System-enforced approval workflows; three-way match automation; duplicate payment detection; credit limit enforcement; automated calculations (depreciation, amortization, interest, tax); system-enforced segregation of duties; input validation (required fields, format checks, range checks); automated reconciliation matching |
| IT-dependent manual | Manual, but reliant on the completeness and accuracy of system-generated information | Management review of a system-generated exception report; supervisor review of a system-generated aging report to assess reserves; reconciliation using system-generated trial balance data; approval of transactions identified by a system-generated workflow |

The three-way match of purchase order (PO), receipt and invoice appears under two types. A person verifies it in the manual form, while in the automated form the system blocks payment when the three do not match. Reconciliation appears under all three: prepared and reviewed by people, matched automatically, or performed on system-generated trial balance data.

The third type carries a double test. The tester examines the manual review, approval and follow-up on exceptions, and also the underlying report or data, called IPE (Information Produced by the Entity). IPE testing confirms that what the reviewer relied on was complete and accurate. The skill does not provide audit or legal advice.